`content_scan.reason` values from the Claude Enterprise Plugins API come with hyphens or with underscores, and one request header decides which. With the beta header `anthropic-beta: ce-plugins-2026-09-01`, a value reads `credential-exposure`. Without it, the same value reads `credential_exposure`. Some releases of the SDK and the `ant` CLI add this header automatically, and upgrading to a release that omits it changes the strings returned. Any code that compares against these strings can stop matching after such an upgrade.